**Cloud platform artifacts in the Anthropic Java SDK**

The Anthropic Java SDK has a core dependency and a set of companion artifacts for reaching Claude through cloud platforms. The core is `anthropic-java`, which a Gradle build pulls in with `implementation("com.anthropic:anthropic-java:3.24.0")`. A platform artifact does not replace it. It is declared beside `anthropic-java`, and the two carry the same version number.

Five platform artifacts exist:

- `anthropic-java-vertex`
- `anthropic-java-bedrock`
- `anthropic-java-foundry`
- `anthropic-java-aws`
- `anthropic-java-google-cloud`

The last two deserve attention because they are easy to mix up with others in the list. `anthropic-java-aws` serves Claude Platform on AWS, and it is a distinct artifact from `anthropic-java-bedrock`. Likewise, `anthropic-java-google-cloud` serves Claude Models on Google Cloud (Anthropic managed), and it is distinct from `anthropic-java-vertex`. The Google Cloud artifact is in beta. Picking an artifact therefore means knowing which offering the project uses, and the name of the cloud vendor alone does not settle it.

The version rule is simple to apply. A project on `anthropic-java` 3.24.0 that targets Claude Platform on AWS adds `anthropic-java-aws` at 3.24.0, and moving one to a new version means moving the other as well.

One class that comes up in cloud platform setup sits outside the `com.anthropic` packages. `GoogleCredentials` belongs to `com.google.auth.oauth2`, so its import reads:

```java
import com.google.auth.oauth2.GoogleCredentials;
```